Claude Fable 5.2 and Claude Opus 5.6 appear on exactly the same platform lists for async tools, which let Claude continue on the Messages API while a slow tool call is marked running. Both are supported on the Claude API, Claude Models on Google Cloud (Anthropic managed and Google managed), Microsoft Foundry (hosted on Anthropic), Claude Platform on AWS, and Amazon Bedrock (bedrock-runtime). For bedrock-runtime, that means InvokeModel only, not Converse, and not AWS GovCloud. Amazon Bedrock and Microsoft Foundry (hosted on Azure) list neither model.